A sales trader keeps a stack of pre-earnings notes on his desk and often cannot tell at a glance which company or quarter each covers. He asks what the top of a generated note would show.

In the earnings-preview-single skill, from the S&P Global partner plugin in Anthropic's GitHub repository anthropics/financial-services, page 1 is the cover and thesis page. It opens with a yellow, centered AI disclaimer banner reading "Analysis is AI-generated — please confirm all outputs". A header follows with the company name and ticker, the industry and the report date, laid out as Company name (TICKER) | Industry | Report date. Then comes a title that must be thematic and specific to the quarter being previewed. The skill's example is "Walmart Inc. (WMT) Q4 FY2026 Earnings Preview: Holiday Harvest — Can Furner's First Print Confirm the $1T Thesis?"